Once a week, an engineer at a drone-photography marketplace clicks through claude.ai by hand to see whether anyone has given Claude extra repositories or domains. Claude Tag read-only mode, which refuses most manual Claude Tag changes in claude.ai and Slack, is already on, yet additions still appear.

They appear because the mode allows some changes to Claude Tag Bundles, the objects that give Claude access to things such as repositories. Editing what a Bundle holds is one example.

The weekly chore belongs in her pipeline, the scripts or Terraform configuration that call the Claude Tag API. For each Bundle, the pipeline compares four things against the values it set: repositories, plugins, credentials, and domains. A mismatch points to a change made outside the pipeline. This comparison catches only some of the permitted Bundle changes, not all. The Claude Tag API is in beta and limited to Claude Enterprise organizations.